One reply in twenty looks truncated to the developer of a public library's acquisitions assistant. Claude asked to run a budget script and also asked for circulation figures from the library's own lookup function, but the script's output is nowhere in the response. The developer added a retry that resends the original question.

Nothing was lost. When Claude calls an application's client tool (one that the application runs itself) alongside the code execution tool, the Claude API returns the code execution call without its result. The result arrives in a later response, after the application sends back the `tool_result` blocks for its client tools.

Instead of retrying, the app should run the circulation lookup, return its `tool_result` block, and read the script's output from a later response. Response handling should treat a code execution call with no matching result as pending in this case.